# Troubleshooting: a file kept its changes after a Claude Agent SDK rewind

**Symptom.** You enabled file checkpointing, called `rewindFiles()` (TypeScript) or `rewind_files()` (Python) with a checkpoint UUID, and one or more files still show the agent's changes.

**Background.** Checkpointing covers modifications made through the Write, Edit, and NotebookEdit tools, because the SDK takes its backup just before one of those tools touches a file. A normal rewind has Claude Code delete files it created and restore files it modified. Check these causes in order.

**Cause 1: a Bash command changed the file.** A change made by `sed -i` or any other Bash command is not undone. The exception is a file that a tool such as Write or Edit had modified in the main conversation. If only shell commands ever touched the file, the rewind leaves their changes in place.

**Cause 2: a subagent made the edit.** Edits by subagents are not tracked. Skills are treated differently: a skill with `context: fork` that runs in the foreground does have its edits tracked, so a foreground forked skill is not the explanation.

**Cause 3: Claude Code skipped the file.** On Claude Code v2.1.216 or later, a rewind passes over certain files. These include symlinks, hard links, files whose parent directory has come to resolve to another location, and files whose backup can't be read safely. Inspect `skippedLinks` on the `RewindFilesResult`: it counts skips of those kinds, so a count above zero points to this cause.